**Q: Added a local-scoped MCP server in Claude Code. Opened `.claude/settings.local.json` and it's not there. Where did it go?**

Look in `~/.claude.json` in your home directory. The word "local" covers two different things in Claude Code. For MCP (Model Context Protocol) servers, local scope means the server is private to you and loads in a single project, and its definition is kept in `~/.claude.json` under that project's path. General local settings are a separate matter: they use `.claude/settings.local.json`, which sits in the project directory. The similar names don't imply a shared file, so your server's absence from `.claude/settings.local.json` is normal.